Kofi, a student building his first Claude Code mod, keeps a paper checklist of things to try by hand after each edit. His mod is a plugin called `first-mod`, whose hooks count tool calls and answer a `/tally` command. He wants the checklist turned into code.

An automated mod test does this: it fires the events the mod's hooks handle, then checks what the hooks did. He writes it in TypeScript, imports `expect` and `test` from `'claude-code/testing'`, and saves it as `first-mod/tests/first-mod.test.ts`:

```typescript
import { expect, test } from 'claude-code/testing'

test('/tally reports the tool calls the mod has seen', async ($, on) => {
  // fire events with $, then check the results with expect
})
```

Each test takes a name and an async function that receives `$` and `on`. Running `claude plugin test` from the `first-mod` directory executes it. Mods need Claude Code v2.1.287 or later.